**An untouched deployment is refused**

If `ant apply` rejects a Claude API deployment that no one edited, check your `ant` CLI version. Certain older releases mistake a field in the deployment response, `async_tools`, for an outside change, and updating to 2.18.0 or later avoids that. Refusals can still occur on the newer versions: any pause or unpause since the last apply triggers one, even a server-initiated pause following a failed run.